**`message_start` and `message_delta` stream events**

`message_start` is the beta Messages API stream event that holds a `BetaMessage` in its `message` field. `message_delta` has `delta`, `usage`, `context_management` and an optional `input_transformations` array (which requires `anthropic-beta: thinking-binding-controls-2026-08-01`). Inside `delta` are `container`, `stop_details`, `stop_reason` and `stop_sequence`. In this event's `usage`, the counts `input_tokens`, `cache_creation_input_tokens`, `cache_read_input_tokens` and `output_tokens` are cumulative.

```python
if event["type"] == "message_delta":
    stop_reason = event["delta"]["stop_reason"]
    output_tokens = event["usage"]["output_tokens"]  # cumulative
```